Lever order in Claude API cost optimization is the sequence in which cost-cutting changes get applied. The free wins lead: prompt caching, input-token hygiene, loop hygiene, output-token hygiene and batch processing, all of which lower the bill without lowering output quality. Tradeoff levers follow them, namely budgets, effort, model choice and multi-model architectures. These exchange cost for intelligence and change what the model can do, so overshooting on one of them loses quality that the free wins never touch.